# Worked example: comparing four latency changes on Opus 5.5

The Claude Cookbook's latency eval, published November 2, 2026, tested a tool-using desk agent on the Claude API. Its baseline was Opus 5.5 at medium effort. Below, p50 is median task latency and p90 is the 90th percentile.

| Setting | Correct | p50 | p90 | $ per task |
|---|---|---|---|---|
| medium (baseline) | 98.4% | 6.2s | 11.8s | $0.0377 |
| medium + no commentary | 99.5% | 6.0s | 12.0s | $0.0376 |
| low | 98.1% | 5.3s | 11.8s | $0.0348 |
| high | 99.4% | 6.6s | 13.2s | $0.0399 |
| medium + fast mode | 99.2% | 2.8s | 5.0s | $0.0766 |

**No commentary.** A system prompt instruction banning text outside tool calls produced no significant latency change, as Opus 5.5 wrote as much either way. Its 1.2-point accuracy gain was significant but may have come from the instruction's closing sentence, which told the agent to fill in the recorder tool's arguments exactly as the manual asks.

**Effort.** Effort sets how many tokens the model spends on thinking, text and tool calls. Low took a significant 13% off p50 and left p90 and accuracy without significant change. High was significantly slower, by 7% at p50 and 12% at p90, and its accuracy difference was not significant.

**Fast mode.** This faster inference configuration for Opus 5.5 offers up to 2.5 times the output tokens per second at twice the standard price. Across low, medium and high effort it reduced p50 and p90 by 53% to 59%, with no significant effect on accuracy, while cost per task about doubled.

Fast mode gave the largest speedup at the highest cost, and low effort gave a smaller one while costing slightly less than the baseline. Service conditions affect latency, so a rerun may not reproduce these figures.